**Capping spend on AWS, Google Cloud or the Claude API**

Whether your agents run through Claude Platform on AWS, Claude Models on Google Cloud (Anthropic managed) or the Claude API, a hard per-session dollar limit is available, and it carries beta status whichever model you use. Requests need the beta header `managed-agents-2026-04-01`. The limit is reached through Managed Agents, where it is called a session budget.